A team running a customer-support chatbot on Claude Fable 5.2 wants to count how many conversations lose Claude's earlier reasoning. Their first replay shows zero losses, and they cannot tell whether the bot is clean or nothing was checked.

Claude Fable 5.2 has preserved thinking: each `thinking` block's `signature` records the system prompt, tools and messages before it, and the Claude API's prefix check requires a match when the transcript comes back. The probe script `drop_block_probe.py` has a `--self-test` mode for the team's doubt. It runs one deliberately broken conversation and confirms that the API notices and reports the break.

```text
python3 shared/preserved-thinking-migration/drop_block_probe.py --self-test --model claude-fable-5-2 --yes
```

The probe sends the `thinking-binding-controls-2026-08-01` beta. Until this test passes, the team's count of prefix breaks cannot be trusted.